**Questions developers ask about losing prefill on the Claude API**

*Why does a request that worked on an older Claude model now come back with a 400?*
Check the final message. If it has the assistant role and holds the first part of a reply for Claude to finish, it is a prefilled response, or prefill. Claude 4.6 models, the models after them, and Claude Mythos Preview do not accept a prefill on the last assistant turn, and they answer such requests with a 400 error.

*Do I have to delete every assistant message from my conversation history?*
No. Only the last turn is restricted. Assistant messages at other positions in the conversation are unaffected, and models earlier than Claude 4.6 still support prefills.

*Why was it removed?*
Model intelligence and instruction following have improved enough that most of the jobs prefill did no longer call for it.

*My prefill kept Claude from declining harmless requests. What replaces it?*
Clear prompting inside the `user` message should be sufficient. On the models that dropped prefill, Claude is much better at refusing only when a refusal is appropriate.

*How do I resume a reply that stopped partway?*
Put the resume instruction in the user message and quote the text where the reply ended:

```text
Your previous response was interrupted and ended with `[previous_response]`. Continue from where you left off.
```

When the resume logic exists only to handle errors or incomplete responses, and a fresh attempt carries no UX penalty, retry the request instead.